**Q: Resources I expect to see are missing when I use `ant`, the Claude Platform CLI. How can I tell which identity it's really using? And could the same check double as a liveness probe in CI?**

Run the diagnostic command:

```bash
ant auth status
```

Look for the rows marked `(active)`. One shows the credential source that won, and another shows the workspace that won. If either one isn't what you intended, you've found why the workload picked the wrong credential or workspace.

As for CI, no. `ant auth status` reports status and doesn't perform a health check, so its exit status isn't something to script against. Read its output when you're troubleshooting, and keep its exit code out of conditionals and pipeline gates.